**A stored Claude Tag `reply_mode` can't be cleared**

`reply_mode`, the Claude Tag setting for how Claude takes part in a Slack channel, has no clear operation once a channel stores it. In the Claude Tag API (beta, Claude Enterprise organizations only), sending `null` to a channel that stores a reply mode returns `400`. Claude's default behavior is restored by storing the `automatic` type through Update Slack Channel:

```json
{"settings": {"reply_mode": {"type": "automatic"}}}
```